**Draft, Current and Final: MCP revision markers**

Revisions of the Model Context Protocol (MCP) specification may carry one of three markers:

- **Draft** is an in-progress specification that is not yet ready for consumption.
- **Current** is the current protocol version. It is ready for use and may continue to receive backwards compatible changes.
- **Final** is a past, complete specification that will not be changed.

The revision marked Current is `2026-07-28`.